An organization that uses both server-delivered settings and device-deployed MDM policy will find that Claude Code reads most keys from only one of them by default, yet certain keys follow rules of their own. A machine's `allowedProviders` list combines with the server-managed list (v2.1.285 or later). Also handled separately are the `env` block, a small set of cross-source lock keys such as the sandbox allowlist locks, login keys like `forceLoginGatewayUrl` and `forceLoginOrgUUID`, and the keys `allowedAdminConsoleOrgUUIDs`, `enforceAnthropicSignIn` and `customHeadersHelper`. These are the per-key exceptions across managed sources.